Asking an organization owner to attach a Claude Tag Bundle (which gives Claude access to things such as repositories) on your behalf won't get around a refusal in claude.ai, because an owner's manual change of a restricted kind is turned down too. The owner's option is to disable the restriction in claude.ai. That restriction, used by Claude Enterprise organizations whose scripts or Terraform call the beta Claude Tag API, is Claude Tag read-only mode.